`pending` is the only status in which a Claude Enterprise invite can be withdrawn through the Admin API. Once the invite reads `accepted` or `expired`, withdrawal is no longer possible. Withdrawal is also the first half of making a correction: to change the email address or the role on an open invitation, withdraw it and then create a new invite with the right values.